Code reviewers at an architecture-drafting assistant check every model swap by hand, worried that someone will pick one that stores requests in the account reserved for eligible firms.

Amazon Bedrock can enforce this. In an AWS account that has zero data retention (ZDR) for end customers, setting the retention mode to `none` makes Amazon Bedrock block any model that would store requests or responses. Do it in each AWS region you use, only in accounts that have ZDR, and after checking your models and noting the current mode. Each endpoint has its own setting; on `bedrock-runtime`:

```bash
aws bedrock put-account-data-retention --mode none --region us-east-1
```

Two exceptions apply. If the account or project serves Claude Fable, don't change the mode, because `none` can block Claude Fable; contact the Anthropic account team. If the account or a project is set up for Enterprise Frontier Safeguards, ask the account team before changing its mode.